A developer on an internal-tools team has built an MCP server that offers an interactive page, a small dashboard that loads charts from the company's metrics website. She wants it to appear during Code sessions in Claude Desktop, but in her test the charts stay empty. The company runs a third-party (3P) deployment.

Claude Desktop v19.9903.0 (2026-12-10) added interactive pages from MCP servers to Code sessions in 3P deployments. A page could load from the websites that it names, if the `coworkEgressAllowedHosts` setting allows them.

She checks two things: that the page names the metrics website, and that the administrator has allowed that site in `coworkEgressAllowedHosts`. Version 19.28495.1 (2026-12-15) later changed these pages so that one can also load from websites that only its server's resource list names.